To stop a runaway research job, the developer of a grant-writing assistant capped what each run may spend. Her finance colleague asks two things: which prices the cap is measured against, and whether the hours that a run stays active are counted.

On a self-hosted Claude Managed Agents server, session budgets use the server's prices. By default, those are Anthropic's list prices as of the release that you installed, so the defaults reflect that release.

Two needs require you to set your own prices on the server:

- counting a session's running time toward its budget
- using a budget with your own model ID

For the grant-writing assistant, the default prices don't count running time. If the team wants long-running sessions to consume budget for their duration, it has to set its own prices first.